What a page previewed in Code can load depends on the version of Claude Desktop on third-party (3P). Before 6.6395.0, turning the built-in browser off meant that the egress allowlist `allowedEgressHosts` didn't apply to previewed pages. Starting with 20.12914.0, previews have a second set of permitted sites on the condition that the built-in browser is on and uses the `block` policy. Those extra sites are the ones in `builtinBrowserAllowedDomains`.